An operations analyst at a hotel chain wants a morning tally of how last night's bulk Claude job went. She needs to know which outcome labels can appear so that her report has a column for each.

Every line of a Claude API Message Batch results file has a `result` object whose `type` takes one of four values. `"succeeded"` marks a `MessageBatchSucceededResult`, `"errored"` a `MessageBatchErroredResult`, `"canceled"` a `MessageBatchCanceledResult`, and `"expired"` a `MessageBatchExpiredResult`. Four columns cover them all, and plain Python can count them from the downloaded `.jsonl` file:

```python
import json
from collections import Counter

with open("results.jsonl") as f:
    counts = Counter(json.loads(line)["result"]["type"] for line in f)

for t in ("succeeded", "errored", "canceled", "expired"):
    print(t, counts[t])
```

The value is spelled `"canceled"`, with one l.